**`fallbacks` with async tools**

`fallbacks` lists the models for server-side fallback in the Claude Messages API. When a request has the wait tool (which Claude calls to wait on async calls), a running result (the call is still running), or a late result (sent for an earlier call), each model in `fallbacks` must support async tools. Otherwise the request returns a 400 error. A model that you fall back to on the client side must support async tools as well.